**Steering a bulky tool toward scripts**

Some tools return thousands of rows that are best filtered by a script before anything reaches the model's context. Programmatic tool calling on the Claude API lets you steer such a tool toward code execution, though it cannot guarantee that route. A model such as `claude-sonnet-5-6` is strongly guided to call the tool from code alone, yet a `tool_use` block with `"caller": {"type": "direct"}` remains possible and your handler has to cope with it. No security decision should rest on this steering. The setting that produces it is:

```json
"allowed_callers": ["code_execution_20260120"]
```